A Google Cloud project ID and a workspace ID are what you gather before using Terraform with Claude Models on Google Cloud (Anthropic managed). The Anthropic Terraform provider reads the project from `google_cloud_project` and the workspace from `workspace_id`, while `platform` set to `"google_cloud"` selects this platform. None of the three arguments may be left out of the block.

```hcl
provider "anthropic" {
  platform             = "google_cloud"
  google_cloud_project = "my-project-id"
  workspace_id         = "wrkspc_01AbCdEf23GhIj"
}
```